Sometimes a workload configured for Workload Identity Federation (WIF) authenticates with an API key and never performs the token exchange. The cause is credential precedence in the Anthropic SDK: a key or token variable in the environment is chosen ahead of federation. Unsetting that variable lets the SDK federate. The two to look for are `ANTHROPIC_API_KEY` and `ANTHROPIC_AUTH_TOKEN`.